**How to set up the Anthropic Go SDK and create a Managed Agents environment**

These steps take a Go project from installation to a cloud environment for Claude Managed Agents, using the SDK's beta namespace.

1. Install the module. The path ends in `/v2`.

```bash
go get github.com/anthropics/anthropic-sdk-go/v2
```

2. Import the main package, which is named `anthropic`. Client options live in a second package, `github.com/anthropics/anthropic-sdk-go/v2/option`, which this program does not need.

3. Build the client with no arguments. `anthropic.NewClient()` looks for credentials in `ANTHROPIC_API_KEY`, or `ANTHROPIC_AUTH_TOKEN`, or a profile from `ant auth login`. For local development, prefer this over a hardcoded key.

4. Call `client.Beta.Environments.New` with a name and a cloud configuration.

```go
package main

import (
    "context"
    "fmt"

    "github.com/anthropics/anthropic-sdk-go/v2"
)

func main() {
    client := anthropic.NewClient()
    ctx := context.Background()

    environment, err := client.Beta.Environments.New(ctx, anthropic.BetaEnvironmentNewParams{
        Name: "my-dev-env",
        Config: anthropic.BetaEnvironmentNewParamsConfigUnion{
            OfCloud: &anthropic.BetaCloudConfigParams{
                Networking: anthropic.BetaCloudConfigParamsNetworkingUnion{
                    OfLimited: &anthropic.BetaLimitedNetworkParams{
                        AllowPackageManagers: anthropic.Bool(true),
                        AllowMCPServers:      anthropic.Bool(true),
                    },
                },
            },
        },
    })
    if err != nil {
        panic(err)
    }
    fmt.Println(environment.ID) // env_...
}
```

5. Check the result. The call returns the environment together with an error value, and a successful run prints an ID that begins with `env_`.

The `OfCloud` variant selects a cloud environment. Inside it, `OfLimited` selects limited networking, and the two boolean fields permit package managers and MCP servers. Both flags are wrapped in the `anthropic.Bool` helper.